A command-line PHP tool that echoes a Claude Managed Agents agent's replies has to pick them out from the other events on the session stream and then dig one level deeper. The reply is an array of blocks, and only blocks with `$block->type === 'text'` should have `$block->text` printed. The event to look for in the beta SDK's stream loop is `agent.message`, and the blocks are in its `content` property.

```php
if ($event->type === 'agent.message') {
    foreach ($event->content as $block) {
        if ($block->type === 'text') {
            print($block->text);
        }
    }
}
```